A developer who needs to know how much larger their own requests become on Claude Mythos 5.1 should measure instead of multiplying by 1.3. Counts on Claude Fable 5, 5.1 and 5.2 and Claude Mythos 5, 5.1 and 5.2 run about 30 percent above those on models before Claude Opus 4.7, but the content of each prompt moves the exact number. The method takes two calls with an identical request: one naming the model in use today, one naming the planned model. Both go to the token counting endpoint, `messages/count_tokens`, and the gap between the returned `input_tokens` values is the workload's difference.